`azureADTokenProvider` is an option of the `AnthropicFoundry` constructor in the Anthropic SDK for Microsoft Foundry (`@anthropic-ai/foundry-sdk`, TypeScript). Passing it makes the client use Azure AD (Microsoft Entra) authentication instead of an API key when it accesses the Claude API via Microsoft Azure AI Foundry. This option exists for enhanced security.

```ts
// azureADTokenProvider is the result of getBearerTokenProvider from @azure/identity
const client = new AnthropicFoundry({
  azureADTokenProvider,
  resource: 'example-resource',
});
```